Filename, then content, then content type: that is the order of items when a file upload is written as a tuple in the Anthropic Python SDK. The tuple is only one of three options. A developer may instead supply a `PathLike` object such as `pathlib.Path`, or a file-like object of type `BinaryIO`. Whichever form is chosen, it goes into the `file` argument of `client.files.upload()`.

```python
from pathlib import Path
from anthropic import Anthropic

client = Anthropic()

# PathLike form
client.files.upload(file=Path("/path/to/file"))

# (filename, content, content_type) form
client.files.upload(file=("file.txt", b"my bytes", "text/plain"))
```